**Q: Syntax for `/legal-hold` in litigation-legal? And can I see every matter's hold at once?**

In the Litigation Counsel plugin (`litigation-legal`) of anthropics/claude-for-legal, the skill's argument hint is:

```
[slug] [--issue | --refresh | --release | --status]
```

The slug identifies a single matter, and the flag picks the mode. If you give no flag, the skill prompts you. For the view across all matters, pass `--status` with no slug:

```
/legal-hold --status
```

In that case the skill tells Claude to read `_log.yaml`, the plugin's matter log, and produce a portfolio-wide hold report.